For every new beer, a craft brewery's Claude app creates a label drawing, a product web page, a printable PDF, a JSON recipe and plain tasting notes. The developer wonders how each will look to whoever reviews the eval.

In the claude-api skill's full eval viewer, the attachment's `kind` decides the display:

- `image` and `svg` are drawn inline, which covers the label.
- `html` appears in a sandboxed scrollable iframe, which covers the product page.
- `pdf` opens in the browser's native viewer.
- `json` and `text` appear in a `<pre>`, which covers the recipe and the notes.

Every attachment has a Hide/Show toggle, so a reviewer can fold away the long ones. These displays belong to the full viewer (`build-report.mjs`) only. The lite builder links trace files, and the reviewer opens each attachment's `ref` path directly.